A heating and cooling company gives its technicians a field assistant built on Claude Opus 5.5. After refusals, some retries on a second model came back as errors, while others went through at full cost. The developer sets up a ledger that counts the errors as spend and marks the full-cost retries as awaiting reimbursement.

Both entries are wrong under the billing rules of fallback credit, the Claude Platform beta (header `fallback-credit-2026-07-01`) where a retry redeems a refusal's credit token to have cached tokens billed as cache reads. A retry that the API rejects isn't billed, so the errors cost nothing. A retry that was served at the normal price is never credited later, so those charges are final. The developer removes the reimbursement column and works on prevention: sending the beta on every request that might be refused, and retrying within 5 minutes, before the token expires.